**Turning skills on with one setting**

Daniel builds a report-writing agent and keeps editing two separate settings, `allowed_tools` and `setting_sources`, just so the main session can use his team's skills. Version 0.1.62 of the Claude Agent SDK for Python removed that chore by adding a top-level `skills` parameter to `ClaudeAgentOptions`. It accepted `"all"` for every discovered skill, a list of named skills, or `[]` to suppress all skills.

```python
ClaudeAgentOptions(skills="all")               # every discovered skill
ClaudeAgentOptions(skills=["weekly-report"])   # only named skills
ClaudeAgentOptions(skills=[])                  # no skills
```

One later change affects the list form. Version 0.2.129 made names containing wildcards (`*`, `:*`), parentheses, commas, control characters, a leading `/`, surrounding whitespace or surrogate code points raise `ValueError` at connect time. Daniel should write `skills="all"`, or a `Skill(...)` rule in `allowed_tools`, instead of `skills=["*"]`.